Sofia is reorganizing a front-end project into new folders, and approving each small file change in Claude Code has become tedious. She still wants a say before Claude runs anything bigger, like installing packages.

Accept edits, one of Claude Code's permission modes, covers this case. In it, Claude edits files without asking. Common filesystem commands such as `mkdir`, `mv` and `rm` also run without asking, which suits the folder creation and file moves her task involves. Other commands still require her approval. She should note that `rm` is on the no-prompt list, so file deletions can happen without a confirmation in this mode. If she would rather approve those too, Manual mode asks before every file edit and shell command. Permission behavior can be configured in the Claude Code settings file.